**The Shape of a High-Volume Meeting Platform in the Zoom Plugin**

The Zoom plugin is a partner-built Claude plugin in Anthropic's knowledge-work-plugins GitHub repository. One of its use cases, "High-Volume Meeting Platform", covers the design of a distributed system that creates large numbers of Zoom meetings and keeps meeting state accurate under retries, webhook delay and partial outages.

The architecture has three paths.

*The command path* handles requests to act. An API Gateway feeds a Command Service, and that service works with four components: an Idempotency Store, a Token Broker, the Zoom REST API and an Outbox / Queue.

*The webhook ingress path* handles events, which arrive as webhooks (notifications sent over HTTP when something happens). An event passes through Signature Verification, a Durable Queue and Projection Workers before it reaches the Meeting State Store. A projection is a view of current state that is built up from events.

*The recovery path* holds Retry Workers, a Reconciliation Poller and DLQ Replay. DLQ stands for dead-letter queue, the place where messages that could not be processed are held.

Two of the pattern's core rules are visible in this layout. The first is to keep the command plane and the event plane separate, which matches the split between the path that begins at the API Gateway and the path that begins at webhook ingress. The second is to require idempotency keys on all meeting-creation requests. An idempotency key is an identifier that lets a system recognize a repeated request as the same request, and the command path includes the Idempotency Store among the Command Service's components.